**I assumed the only cost advice in Anthropic's Fable 5 orchestration webinar was "hand work to a cheaper model." Is that all it covers on spending?**

No. The webinar, "Building on the Claude Platform: Claude Fable 5 and model orchestration patterns," does cover handing work to a cheaper model through the advisor strategy, in which a smaller, cheaper model does the work and Claude Fable 5 sets the strategy. It also names four further ways to manage cost among the things that attendees will learn: effort levels, prompt caching, batch processing, and task budgets. The session includes eval results on intelligence and cost as well.